**What goes into an on-demand compaction request?**

*New to this. To get a summary with the Claude API's on-demand compaction beta (`compact-2026-09-04`), do I build a special slim request, perhaps on a cheaper model with no tools?*

No. Start from a request that you already sent and reuse exactly its `messages`. Send them to the model that the conversation runs on, with the conversation's own `system`, `tools` and `thinking` settings. Then add the `compaction` field and set a `max_tokens` large enough for the summary:

```json
"compaction": {"type": "summarize"},
"max_tokens": 16000
```

Those are the additions to the body; the beta header goes on the request too. Switching to another model, dropping the tool list or trimming the messages departs from the shape that this append-only form calls for.